**When code can't see an attached spreadsheet**

Gustavo, a facilities analyst, attaches a spreadsheet of building energy readings to a chat and asks Claude to chart it on his laptop. The code can't read the file. His employer's Claude organization has HIPAA compliance enabled.

This is expected. In HIPAA organizations, Claude Science code running in the virtual machine on a member's Mac or Windows PC can't read files attached to the chat. To use his own data there, Gustavo selects **+** in the message box, then **Add folder**, and picks the folder that holds the spreadsheet.

The limit also works in the other direction: Claude can't add files from members' computers or SSH machines to the chat. The folder he adds must not contain protected health information (PHI), because Claude Science isn't HIPAA eligible or covered under the Business Associate Agreement (BAA).